**No need for a separate "reasoning pass" in a ski resort concierge**

Believing that Claude's thinking and its tools had to be kept apart, a developer split a ski resort concierge in two: one request to reason about the guest's day, another to call the lift-status, snow-report and rental tools. The glue code between them keeps breaking.

That separation is unnecessary, because adaptive thinking on the Claude API works together with tool use. The combination holds for one tool call, as when a guest asks only whether a lift is open, and for several tool calls, as when a full day's plan needs all three lookups.

Anthropic's cookbook "Use thinking with tools" covers both cases. It also covers a duty that comes with the combination: the application has to pass the thinking blocks, which carry Claude's reasoning, back correctly.